A team with linked organizations tries a key that was created for the parent organization and never bound to a single one. The sign-out is refused with 401, the very status that a deleted, invalid, or absent key would produce, so the key's origin is worth checking. A missing `write:members` scope shows up as 403 instead. Both responses come from the beta member sign-out for Claude Enterprise on the Admin API, `POST /v1/organizations/users/{user_id}/sign_out`.